Bug reports reach the maintainer of an open-source terminal chat client: for some users, every request is refused after an update that added a request-wide caching option. Those users have configured a different model or hosting platform from the maintainer's own.

Automatic prompt caching for Claude is not available everywhere. On a model or platform without it, the top-level `cache_control` field is rejected, not ignored. There, only explicit markers, meaning `cache_control` set on individual content blocks, can be used.

The client should check whether the configured model and platform support automatic caching. Where they do not, it omits the top-level field and marks blocks directly. A shared system prompt gets a marker on its last text block:

```json
"system": [
  {"type": "text", "text": "<large shared prompt>", "cache_control": {"type": "ephemeral"}}
]
```

For the conversation, the client marks the last content block of the newest turn on each request.